At a genetics lab, Jonas runs long sequence comparisons through a Model Context Protocol (MCP) server. When his laptop's Wi-Fi drops, the result is lost and he starts again. The lab's developer considers buffering stream events on the server so that the client can reconnect and catch up.

MCP's tasks primitive fits this need. SEP-2575 ("Make MCP Stateless"), a Final proposal created 2025-06-18, says that workloads needing durability or resumability MUST use tasks. Tasks provide explicit mechanisms for fetching results after a connection drop. The buffering idea rebuilds something the proposal removes: resumable SSE streams via `Last-Event-ID` are gone, because a dropped connection implicitly cancels the request. The developer should run the long comparisons through the tasks primitive, so that the client can fetch the result after reconnecting.

SEP-2575 omits changes made after finalization; the current MCP specification is authoritative.